A company holding more cash and equivalents than total debt ends up with an equity value above its enterprise value on this adjustment, because its net cash is added. For a company whose debt exceeds its cash the effect reverses: the positive difference comes off enterprise value and lowers equity value. Both outcomes follow from the net debt rule, total debt minus cash and equivalents, listed among the critical adjustments in DCF Model Builder (`dcf-model`), a skill in the model-builder plugin of anthropics/financial-services.